**What the AI Fluency Index covers and leaves out**

Anthropic's AI Fluency Index (February 2026) measured only 11 of the 24 behaviors defined with the 4D AI Fluency Framework. Those 11 are directly observable when people interact with Claude on Claude.ai or Claude Code. The remaining 13 happen outside the chat interface, which makes them much harder to track, so the study did not measure them. Examples include being honest about AI's role in work and considering the consequences of sharing AI-generated output. Anthropic called the unobservable behaviors arguably some of the most consequential dimensions of AI fluency.